A nursing lecturer named Tobias has two free afternoons between terms. He wants to spend them learning how to teach students to work with AI, and he would like something to show at his annual review. Before committing, he needs to know how long the training takes and whether finishing it earns any recognition.

The Claude Academy course Teaching AI Fluency answers both questions. It takes 4.5 hours and includes 1 quiz, so Tobias can fit it into his two afternoons. After finishing the course, he has the opportunity to take a final assessment and earn a completion badge. His plan is therefore to work through the 4.5 hours of material on teaching and assessing AI fluency, then take the final assessment for the badge that he can mention at his review.